The `matters/_README.md` file in the `litigation-legal` plugin (anthropics/claude-for-legal) explains how to fix a mistake in a matter's history. A past entry that turns out to be wrong should not be edited. A new entry is appended that references the wrong one and corrects it. The README's stated reason is that "The record of the correction is as important as the correction itself."